`stop_reason` is the Claude Messages API field that says why generation ended, and response handling code should always check it. This Python example gives five values their own handlers (functions that the application defines) and sends `end_turn` and everything else to a default that returns the first text block.

```python
def handle_response(response):
    match response.stop_reason:
        case "tool_use":
            return handle_tool_use(response)
        case "max_tokens":
            return handle_truncation(response)
        case "model_context_window_exceeded":
            return handle_context_limit(response)
        case "pause_turn":
            return handle_pause(response)
        case "refusal":
            return handle_refusal(response)
        case _:
            return next(
                (block.text for block in response.content if block.type == "text"),
                "",
            )
```